Marek, a network engineer, notices Claude Desktop on staff laptops contacting Anthropic at short intervals, even though his company's inference runs through a third-party provider (Desktop 3P). He wants to know what explains it and whether the data is anonymous.

If an Owner has turned on **Report desktop usage to this organization** in the Enterprise Admin Console, usage analytics is one such source. With it on, Claude Desktop sends usage counts to Anthropic every few minutes while in use, and again when the app quits. Anthropic stores those counts for the organization. They aren't anonymous: each report is tied to the user's Claude account, and the **Desktop usage** page shows rows by name and email. The reports carry counts and metadata, never prompts or responses.